Claude Haiku 4.5, Claude Sonnet 4.5, Claude Opus 4.5 and Claude Sonnet 4.6 can all reason about a tool result before the next step while running manual extended thinking, the legacy Claude API mode with `type: "enabled"` and a `budget_tokens` value. This behavior, interleaved thinking, needs an addition to the request in that mode. The addition is a beta header, deprecated on Claude Sonnet 4.6, named `interleaved-thinking-2025-05-14`.